Gabriel, a startup founder, is comparing sandbox vendors for two agents built on the Claude Agent SDK. One extracts data from receipts in sudden bursts, with a new container per task. The other is a Slack bot that never stops. He had planned to choose whichever vendor looked cheapest.

Both startup speed and billing should be matched to the session pattern. Cold-start latency is the time from creating a sandbox to being ready to accept the first request. Ephemeral patterns, which create a container per task, need sub-second starts, while long-running patterns on persistent containers tolerate more.

Providers bill per second, per request, or at a flat hourly rate. Per-second pricing suits bursty ephemeral workloads, and hourly billing suits long-running sessions. Gabriel's receipt extractor calls for sub-second starts and per-second pricing. His Slack bot can accept a slower start and hourly billing.